Per-user or per-group targeting has no dedicated key in Claude Code's current settings schema. Administrators instead deliver separate settings to each group by one of three routes. Endpoint-managed settings use a distinct managed settings file or MDM profile on each group's devices; if a device also has an organization-wide source, check which source applies. The Claude apps gateway takes one gateway policy per group. Server-managed settings, on an Enterprise plan, allow a configuration per group in the admin console.